Choosing On demand in one Claude chat affects that chat alone, and the same holds for Auto and Always available. The choice also isn't locked in, since a user can switch modes whenever they like. This per-conversation scope is how the Tool access setting works. That setting governs the loading of connectors (connected services) and is offered to every user of Claude, Cowork, Claude Desktop, and Claude Mobile.